**I've wired up a few integrations before, and I'm assuming that for Affinity, Claude desktop handles the sign-in side. Is that how authentication works?**

No, authentication sits on the Affinity side. According to its Claude marketplace listing, the Affinity MCP server, the local server that connects Claude to Affinity, handles authentication through the Affinity by Canva desktop app. Canva manages it when you are logged into that desktop app. Claude desktop still has a part to play, since the server is only active while both Claude desktop and Affinity are running, but the login that the listing ties authentication to is your login in Affinity by Canva.